Letting the server screen tool calls is the recommended default for the prebuilt tools in Claude Managed Agents. The server executes what it considers safe, refuses what is high-risk, and pauses whatever it is unable to judge. This screening does not put a person in front of every call, so a tool that requires human review beforehand is given `always_ask`. The server-judged behavior is selected in the toolset's `default_config` with `permission_policy: {type: auto}`.